Who adds the default API version header, and when, differs between v2 of the Claude API Java SDK and the release for API version `2026-10-21`. Under v2, interceptors ran first and the backend supplied the header afterward. Under the new release, the client supplies it first, so interceptors receive a request that already has it. An interceptor that then calls `putHeader("anthropic-version", version)` leaves two values on the header, and it should call `replaceHeaders` instead. The header in question is `anthropic-version`.